**Q: What effort does Claude Opus 5 use if I don't set one? And when is `xhigh` worth it?**

The default is `high`. Effort is the parameter that controls how much the model thinks, and `high` is the recommended starting point for Claude Opus 5. From there, adjust according to your own evals, meaning test cases drawn from your workload.

Step up to `xhigh` for demanding coding and agentic work.

One caution applies to migrations: if your configuration still holds effort defaults chosen for a prior model, don't assume they remain the best fit. Re-run an effort sweep, which means running your evals at each effort level on Claude Opus 5 and comparing the results, then choose settings from that.